Lucas looks after a small internal dashboard repository. He can merge to its default branch, but he isn't an Owner of the company's Claude organization or a Claude Ship admin, and he wants the Claude sign-off check gone from this project.

He can turn off Claude Approvals, the check that reports who still has to approve a GitHub pull request, for one repository without either role. He deletes every policy file, including `.claude/approvals.yml`, from the default branch. If there is an organization policy, `"!org:<repository>/**"` must also be added to the `paths` of each of its rules, in its config repository.

Before deleting, stale-approval dismissal should be on where GitHub requires approvals, and **Claude Approvals** should be removed from the required checks. Afterward, he dismisses Claude's approving reviews on open pull requests.